**Which Xcode to have when the simulator won't show**

Xcode 26.x or Xcode 27, together with installed iOS simulators, is the setup to confirm on your Mac when Claude runs an app and no simulator view appears. With several Xcode installs, the one in use is whichever `xcode-select` points at, and this command prints it:

```bash
xcode-select -p
```

These checks apply to the iOS Simulator pane, a public beta feature of Claude Code Desktop on macOS that gets its simulator devices from Xcode.